A law clinic student in her first year of coding wanted to suggest a change to an open-source set of legal workflow agents, but she wondered whether a beginner would be taken seriously there. The project was Anthropic's GitHub repository anthropics/claude-for-legal, and its file CODE_OF_CONDUCT.md speaks to her worry in its opening commitment. The project commits to "providing a welcoming and respectful environment for everyone who participates in this project," and it names level of experience among the characteristics that make no difference to that promise. The full list covers age, body size, disability, ethnicity, gender identity and expression, level of experience, nationality, personal appearance, race, religion, and sexual identity and orientation. The commitment extends to everyone who participates, so it applies to her first suggestion as it would to a veteran's.